**Telling the identity provider about the browser address**

The platform engineer for a podcast-editing service has terminal logins working against a self-hosted Claude Managed Agents server, and a TLS proxy now answers at `https://cma.example.com`. The identity provider, though, has never been told about that web address, so browser sign-in setup isn't finished.

The console, the webpage the server serves at its API address, signs people in through the application registered for the terminal login. That application needs two additions in the identity provider:

* A second redirect URI: the server's HTTPS address with a trailing slash, `https://cma.example.com/`.
* An allowed origin for cross-origin (CORS) requests: `https://cma.example.com`.

The two values differ by one character. The redirect URI ends in a slash, and the origin doesn't. After saving both, she can check the result by opening the console and signing in.